**What a server can offer Claude's application**

Editing a document, making read-only data available, and packaging ready-made instructions for a frequent workflow are three different needs when linking Claude to an outside service. Each has a matching building block, named tools, resources and prompts respectively. Together they form the complete set of core primitives in the Model Context Protocol (MCP), with servers on the exposing side and clients on the consuming side.